**What happens to our Inference hooks label rule if Anthropic stops reading labels for a while?**

Microsoft Purview label reads are part of the file checks beta in Inference hooks (Claude Enterprise), and Anthropic can pause them. During a pause, files that can hold a label arrive at your AI security server with `sensitivity_labels.type` set to `not_checked`, so your handling of that answer decides their fate. If you allow it, labeled files get through for the length of the pause, and also whenever a single read is skipped or fails. If you deny it, harmless files are blocked at times, because Anthropic can skip a read and a read can be slow or fail. Your rule has to pick an outcome explicitly.